**`SDKAuth` timeout in a Zoom Windows SDK app**

`SDKAuth` is the Zoom Windows SDK call that starts authentication, and its result comes back through a callback. The Windows message loop guide in the Zoom plugin for Claude shows what happens when the app has no message loop: authentication times out because the callback never executes. Its sample log reads:

```
[AUTH] Calling SDKAuth...
[AUTH] Waiting for callback...
[Still waiting after 30 seconds...]
ERROR: Authentication timeout
```

Messages pile up in the queue and are never dispatched, so the wait ends in a timeout.